An IT team planning a Windows rollout of Claude Desktop for Claude for Government may ask which runtimes or frameworks must be pushed to devices ahead of the app. None have to be installed first. The reason lies in the packaging, since the app ships as a self-contained `.msix` package.